Tomás leads operations at a small marketing agency that looks after product catalogs for several retailers. Before his team adopts any add-on for Claude, he writes a short note on what it contains. An analyst has asked for one that helps review Google shopping feeds, and Tomás wants to know how many parts come in the package and what kind they are.

The add-on is the Google Merchant Center - Automations.app plugin, listed in the Claude marketplace on claude.com. Its listing gives both answers in one sentence: "Includes 9 instruction-only skills." His note can therefore record the count as 9 and the type as instruction-only.

For the purpose line, he can use the listing's own description. It says the plugin audits product feeds, diagnoses disapprovals and missing free-listing visibility, and prioritizes catalog, shipping and promotion fixes from Merchant Center exports or authorized read-only reports.